**Where tool calls execute in Claude Managed Agents**

The sandbox of a Claude Managed Agents (beta) session is where file writes, bash commands, and other tool calls run. Two tools are exceptions: web search and web fetch run outside the sandbox. They are still affected by the environment's settings. Under `limited` networking, the `allowed_hosts` list also applies to both tools, and when no hosts are listed they return no pages or search results. An agent that uses either tool needs its hosts added to that list.